**What comes along when switching back to Claude Enterprise**

For Claude Desktop users whose IT team lets them switch, work made with the cloud provider reaches Claude Enterprise in two ways. Scheduled tasks and projects show up upon sign-in. Sessions and chats arrive only after clicking **Import…** under **Settings > Privacy > Import**, where **Add to memory** should also be repeated until **Notes from Cowork** is gone. To make the switch itself, the user picks **Log out** in the account menu and signs in following the restart triggered by the welcome screen's **Or sign in with Claude.ai**.